**Something in my modified Claude Code Base Action is misbehaving and I can't see why. What are the suggested ways to debug it?**

Three approaches appear in the contributing guide for Claude Code Base Action. During development, use `console.log` for debugging. For runtime issues, check the GitHub Actions logs. And when working with `act` (the nektos/act tool that the project's local test script installs), add the `-v` flag to get verbose output:

```bash
act push -v --secret ANTHROPIC_API_KEY="$ANTHROPIC_API_KEY"
```

That command passes the value of your `ANTHROPIC_API_KEY` environment variable to `act` as a secret of the same name.